# How an Agent Skill enters the context window

An Agent Skill is a directory containing a `SKILL.md` file of instructions, plus optional reference files and scripts. Claude does not load the whole directory up front. The content arrives in stages.

At startup, each equipped Skill contributes only a short snippet, its name and description, which is appended to the agent's core system prompt. For a custom Skill called `pdf-processing` (distinct from the pre-built `pdf` Skill), the snippet reads:

```text
pdf-processing - Extract text and tables from PDF files, fill forms, merge documents. Use when working with PDF files or when the user mentions PDFs, forms, or document extraction.
```

Suppose the user then writes, "Extract the text from this PDF and summarize it." The request matches the description, so Claude triggers the Skill. Triggering is a file read performed through bash:

```bash
cat pdf-processing/SKILL.md
```

That call brings the instructions into the context window, and Claude follows them to finish the job.

The `SKILL.md` file of `pdf-processing` also points to `FORMS.md`, a form-filling guide. Extraction and summarizing involve no form filling, so Claude leaves `FORMS.md` unread. Referenced files are opened only when the task calls for them.

These bash reads need somewhere to run. On the Claude API, Skills run in the container of the code execution tool, which is why that tool is a prerequisite for using them.